**Code review: a `provider_config` for customer-owned storage on Amazon S3**

A pull request adds Python code that registers a bucket for customer-owned storage in Enterprise Frontier Safeguards (EFS, beta), which holds a workspace's Sealed Safety Data in the customer's cloud account. The author notes that the setup file from the Claude Console will create the bucket, in `us-east-1`.

```python
storage = client.beta.organization.external_storage.create(
    display_name="Claude retention",
    provider_config={
        "type": "aws",
        "account_id": "1111222233",
        "bucket_name": "Acme.claude-retention-",
        "region": "us-east-1",
    },
)
```

**`type`:** Correct. Amazon S3 buckets use `aws`.

**`account_id`:** This value has 10 digits. The field takes the 12-digit ID of the AWS account that owns the bucket.

**`bucket_name`:** Three rules are broken. Only lowercase letters, digits and hyphens are allowed, so the capital `A` must go; dots are not permitted; and the name has to begin and end with a letter or digit, which rules out the trailing hyphen. Length must be 3 to 63 characters, and the name must be globally unique. Because the setup file creates this bucket, also confirm that the name isn't one used by a bucket you already own.

**`region`:** It must be a region that Anthropic supports and the one where the bucket lives. A mismatch makes activating the bucket fail.

The corrected call, with the result printed:

```python
client = anthropic.Anthropic()

storage = client.beta.organization.external_storage.create(
    display_name="Claude retention",
    provider_config={
        "type": "aws",
        "account_id": "111122223333",
        "bucket_name": "acme-claude-retention",
        "region": "us-east-1",
    },
)

print(f"id: {storage.id}")
print(f"status: {storage.status.type}")
```